**Whose name the ledger stamps on a merchant change**

Each change in the ledger of the anthropics/commerce-agents merchant agent carries a stamp, and that stamp is the operator. In the reference setup there is a single operator working for a single store, both taken from the environment. The operator comes from `MERCHANT_MCP_OPERATOR` and the store from `MERCHANT_MCP_MERCHANT_ID`, which are settings of merchant-mcp-server, the MCP server called by the hosted agent on Managed Agents.